**Worked example: a one-page proposal for a summarization job on Claude Sonnet 5**

A developer must propose a monthly job that sends 10 million input tokens to Claude Sonnet 5 (`claude-sonnet-5`) and receives 2 million output tokens. The template asks for cost, model status, and background on the model.

**Cost.** At base prices of $2 and $10 per million tokens, input comes to 10 × $2 = $20 and output to 2 × $10 = $20, for a total of $40. Batch API requests are 50% off on input and output, which brings the job to $20. Should prompt caching be added, a cache read on Claude Sonnet 5 costs $0.20 per million tokens, or 10% of the base input price. That percentage is not universal, since Claude Sonnet 5.6 reads cost 5% of base input. The developer cites https://platform.claude.com/docs/en/about-claude/pricing, the Claude Platform Pricing page, where the full list carries both batch discounts and caching rates.

**Status.** Claude Sonnet 5 is Active (legacy), and Anthropic suggests considering a migration to Claude Sonnet 5.6. The proposal names Claude Sonnet 5.6 as the alternative, so the developer needs the status of two models. One page supplies both: "Model deprecations", at https://platform.claude.com/docs/en/about-claude/model-deprecations, reports lifecycle status for all Claude models.

**Background.** The template's last field reads "How was this model evaluated for safety, and what was decided about deploying it?" The developer links the Claude Sonnet 5 system card on anthropic.com, https://www.anthropic.com/claude-sonnet-5-system-card. The safety evaluations are documented there, and so are the deployment decisions, so that one link answers both halves of the question.

The finished proposal lists $40 at base prices, $20 with batching, and three links.